A property manager has a folder of lease documents on her laptop. She wants to look through them, fill in a few blanks, sign one, and combine two others, all from the Claude Desktop app she already uses.

PDF Tools, a plugin listed in the Claude marketplace, covers this kind of work. Its listing describes it as turning Claude Desktop into a complete PDF workstation with local file operations, meaning the files are handled on her own computer. With it she can open any PDF already on the machine and read and search it in an interactive viewer. She can also fill and sign forms, extract text and data, and merge, split and compare documents. For her leases, that means viewing each one, completing the form fields, adding a signature, and merging the pair into a single file.